**Q: Is there any cost reason to keep the truncated output from a refused request, or can I throw it away and retry clean on the other model?**

Keep it when continuing is possible. With fallback credit, the Claude Platform beta (`fallback-credit-2026-07-01`) for retrying a refused request on another model without paying to cache the conversation twice, continuing from the partial response reduces spend in two ways. The fallback model writes only the rest of the answer, and server tools that already finished aren't billed again.

The partial response isn't free to send, though. It is billed as normal input on the retry, outside the credit's discount, which covers only tokens that the refused request read from its cache.